**What does Claude Fable 5.1 cost these days, and can I still pin it by id?**

You can. Claude Fable 5.1 is the previous Fable release, still served and selectable as `claude-fable-5-1`. Prices per million tokens (MTok):

- Input $10, output $50, unchanged from Claude Fable 5
- Cache reads $0.25, which is 0.025x the input price and a quarter of Claude Fable 5's $1
- Batch $5 input, $25 output

That cache-read price is specific to Claude Fable 5.1, since the figure varies by model. For anything new, prefer `claude-fable-5-2`, the current Fable, which is priced lower at $8 input and $40 output per MTok.